Elena publishes a weather-data server for the Model Context Protocol (MCP). She has an idea for hardening the hosted service that lists servers, and a separate worry that someone could publish an impostor of her package.

Running and securing the hosted MCP Registry service belongs to the Registry WG (Working Group), so her hardening idea goes there. The MCP Security Interest Group does not operate that service; it provides threat input on provenance and publishing. Her impostor worry fits that input, and she can raise it in `#security-ig` on the MCP Contributors Discord. The groups overlap here because server identity, provenance and discovery metadata, the territory of the Server Card WG and the Registry WG, intersect with the Security Interest Group's concerns about admission and the supply chain.